**Parsing the reply straight from the preview buffer**

*To save time, I want to feed text built from `event_delta` events into the next step of my pipeline once it looks finished. Claude Managed Agents, Python. Any risk?*

Yes: the text may be incomplete. These previews are a best-effort display aid in the Managed Agents beta, and the server might stop sending deltas for an event under load. Never treat accumulated preview text as final.

Use the buffered `agent.message`, emitted after the model request completes. It is the authoritative record and arrives complete even when deltas were shed. With `stream` as an open session event stream in Python:

```python
for event in stream:
    if event.type == "agent.message":
        final_text = "".join(
            block.text for block in event.content if block.type == "text"
        )
```